`latest_version_id` and `served_version_id` are two separate fields in the example response of Get Plugin (`GET /v1/organizations/plugins/{plugin_id}`), an endpoint of the Claude Plugins API for Claude Enterprise organizations without HIPAA readiness enabled. Both values start with `pluginver_`, and in the example they differ. A boolean, `served_version_pinned`, sits beside them and is `true` there. The response also has a `components` array whose entries each give a `name`, a `description` and a `type` such as `skill`.